**Q: What does the infringement-triage skill look at before it starts on my facts?**

It begins with your practice profile. The `infringement-triage` skill, part of the ip-legal plugin in Anthropic's claude-for-legal repository, tells Claude to read `~/.claude/plugins/config/claude-for-legal/ip-legal/CLAUDE.md` first and pull five things, each from its own heading:

- your role, from `## Who's using this`
- your enforcement posture, from `## Enforcement posture`
- where you are registered and where you enforce, from `## IP practice profile`
- your integrations, from `## Available integrations`
- your decision posture, from `## Decision posture on subjective legal calls`

The profile is the file that the plugin's cold-start interview writes to describe your practice.